**Q: Steps for setting up Claude Desktop on 3P with a Google service-account key?**

For Google Cloud's Agent Platform (formerly Vertex AI), the sequence is:

1. Create a service account in your Google Cloud project.
2. Grant it the **Vertex AI User** role.
3. Download its JSON key.
4. Use your device-management tooling to place the key file at a fixed path on each device.
5. Set `inferenceVertexCredentialsFile` to that path.

Keep in mind that this puts a long-lived secret on every device and that all users share one service account, so Cloud Audit Logs carry no per-user identity. It suits a proof of concept or a single team and is not recommended for broad rollout.